`inline_agents` under `workflows` is a switch in the `multiagent_20261001` block of Claude Managed Agents (beta). At its default, `{"type": "enabled"}`, a dynamic workflow (the agent's program for running many agents in phases) may define agents of its own. Set to `{"type": "disabled"}`, it may not, and `workflows.predefined_agents` must then hold at least one agent, or the request is a 400. A valid disabled form, with `[...]` as a non-empty list:

```text
workflows: {"type": "enabled", "inline_agents": {"type": "disabled"}, "predefined_agents": [...]}
```

The block type is not accepted on Amazon Bedrock.